**`modelSettings` example for Opus 5.5**

`modelSettings` saves per-model options in a Claude Code settings file. The `settings.json` below gives Opus 5.5, under its canonical name `claude-opus-5-5`, an `effortLevel` of `high`. No other model is affected, so each of them goes on using its own saved level or its default.

```json
{
  "modelSettings": {
    "claude-opus-5-5": {
      "effortLevel": "high"
    }
  }
}
```